**Searching a Pinecone index interactively from Claude Code**

To explore what a Pinecone vector index holds without leaving Claude Code, a user can run an interactive search. The inputs to supply are the name of the index, a namespace and, only if wanted, a reranker for reordering the results. In the Pinecone plugin for Claude Code, the slash command that runs this search is:

```
/pinecone:query
```